Wanting inference for a ferry operator's timetable chatbot to run only in the US, a developer reaches for the habit he learned on Vertex AI and starts typing a region into `ANTHROPIC_GOOGLE_CLOUD_LOCATION`.

That variable is the wrong place. The chatbot runs on Claude Models on Google Cloud (Anthropic managed), the Anthropic-operated Claude API reached through a Google Cloud project. Its location defaults to `global` and should be left there. The regional and multi-region endpoints of Vertex AI, Google's separate offering, have no match on this platform.

US-only inference is chosen in the request, by setting `inference_geo: "us"`. The setting goes on each request, so every code path in the chatbot that calls Claude has to include it. It also affects cost: US-only inference carries a 1.1x price multiplier, the same multiplier as on the Claude API.